**If `user.interrupt` is allowed at the cap, why did it leave no trace?**

*The 400 from my budget-paused Claude Managed Agents session named `user.interrupt` as accepted, so I sent it from TypeScript. No error came back, the status didn't change, and the event list doesn't show it.*

```ts
await client.beta.sessions.events.send(sessionId, {
  events: [{ type: 'user.interrupt' }],
});
```

That is the expected behavior. `user.interrupt` is one of the settle events that a session at its budget cap accepts, but when all threads are paused at the cap, the platform ignores it. The interrupt changes nothing, is never persisted, and does not appear in the event list. To continue, update the session's budget: raise it above the consumed list cost, or remove it with `"budget": null`.